A storage layer in a car-repair diagnosis app trims long strings before saving conversation history. When the history goes back to the Claude API, a 400 `invalid_request_error` appears, and its message begins with `messages.1.content.0`.

That prefix is the position of the offending block. The rest of the message contains:

```text
`thinking` or `redacted_thinking` blocks in the latest assistant message cannot be modified. These blocks must remain as they were in the original response.
```

A request can get this error when its thinking blocks don't match what the API returned. Here the trimming altered a `thinking` block in the latest assistant message. The developer looks up the block at the reported position, then exempts `thinking` and `redacted_thinking` blocks from trimming so they are stored and resent exactly as the API produced them.